The invalid signature error on the Claude API reads:

```text
messages.{i}.content.{j}: Invalid `signature` in `thinking` block
```

It points to the `signature` field of a thinking block that you sent back, and it means the value was cut short, changed, or sent empty. Store the whole signature. For streamed responses, build the message with the SDK's helper, which keeps the `signature_delta` event.